**Letting monitoring read a runner's health port and session metrics**

To let another machine check the health of a Claude Code runner whose VM is locked down for the self-hosted Agent Proxy (public beta), the nftables egress rule accepts reply traffic from port `8080` to your monitoring addresses. Reading session metrics takes a second, copied line for port `9464`:

```text
ip daddr <monitoring-range> tcp sport 8080 ct direction reply accept
ip daddr <monitoring-range> tcp sport 9464 ct direction reply accept
```

A VM with a different health port or SSH port needs `8080` or `22` changed in the rule. Delete the health line when nothing reads the port remotely; otherwise fill in `<monitoring-range>` with the range that does.